There is no obvious file for the freshly issued credential, says a developer at an elevator maintenance contractor who runs a Claude Enterprise MCP tunnel on Docker Compose. None is needed: the setup token is typed at a prompt and passed to the setup component in the `API_TOKEN` environment variable. From the deployment directory, run:

```bash
(
  printf 'Setup token: '; read -rs API_TOKEN; echo
  export API_TOKEN
  docker compose run --rm -T -e API_TOKEN setup </dev/null
)
```

Paste the token when asked. The log finishes with `init completed successfully`.

Use the first host only. On an added host, setup can put a second certificate authority (CA) on the tunnel and replace that host's certificate. Keep `data/` in place, and on a research preview tunnel use release 3.0.0 or later.